A site-reliability engineer for an airline-meal catering tool has time to build two extra monitors for the bucket that Anthropic writes to. Which blind spots deserve them?

Customer-owned storage events (organization webhooks, Claude API beta) follow Anthropic's daily check, and two gaps call for a check of the team's own.

The first concerns the IAM roles for Transcripts and Safety Cases. The daily check can pass while only these roles fail; both events might be missed and `status.healthy` might not change. The monitor watches for those objects in the bucket.

The second is a check that reaches no result. Events might not come until one does, and `status.healthy` is unchanged. The sign is a `status.last_checked_at` that stops moving in `GET /v1/organizations/external_storage/{external_storage_id}` (header `anthropic-beta: efs-2026-10-01`). A removed or changed IAM role can cause it, so the engineer inspects the roles that give Anthropic access.